**Which config change deserves a code-level review in a Claude Code project**

When a teammate edits the start command of an MCP server that the repository shares, Claude Code runs the edited command on the computer of each person who uses that server. Interactive sessions normally ask for approval before starting a repository's MCP server for the first time, while `claude -p` with a single prompt skips that approval and starts project servers right away. Because these commands execute locally, every change to the file that holds them needs the same care as a code change. That file is the project's `.mcp.json`.